A Claude user may be consuming more tokens (the unit that measures Claude usage) than expected, or may want to weigh cost against quality deliberately. Claude Academy addresses both needs and also explains the origins of Claude's answers. The relevant entry, found under "Going deeper" in the "How AI works" collection, is "How context affects Claude's performance and cost."